**Questions and answers on the December 2026 releases of the Anthropic Python SDK**

**Which release added `claude-opus-5-6` and `claude-sonnet-5-6`?**
Version 2.24.0, dated 2026-12-21. It also brought the `schema_enforcement_failed` stop reason, thinking titles (beta), support for Academy enrollments, and a `webhook_key` option on the Google Cloud client.

**Do plugin calls still need the `ce-plugins-2026-09-01` beta header?**
No. Version 2.21.0 (2026-12-14) added plugins and plugin marketplaces outside beta, and the beta plugins methods and commands stopped sending the header, since the API no longer needed it.

**What is the beta method that writes a plugin's installation setting called?**
It is `update`. Version 2.21.0 renamed it from `set` in the SDK and in the CLI, matching the name used outside beta.

**Should code read `id` from a delete response?**
It should prefer the resource-named field where one exists. Version 2.21.0 added fields such as `skill_id`, `message_batch_id` and `telemetry_destination_id` and deprecated `id`. Version 2.23.0 (2026-12-18) did the same for Claude Tag delete responses, and 2.24.0 covered more delete responses.

**Did webhook events change in the same way?**
Yes. Version 2.21.0 deprecated `data.id` in webhook event data and added named resource IDs such as `session_id`.

**Can the usage and cost reports be narrowed to Claude Meetings or Claude Science?**
Both were added to the product filter of those reports: Claude Meetings in 2.21.0 and Claude Science in 2.23.0. Version 2.21.0 also added chat and session tags to the two reports.